**Timeline: when to test resolution over the life of a hillclimb**

Resolution is an eval's ability to see the effect that a decision depends on. Correct cases, harness, metrics and grader do not guarantee it. This timeline places the related work for an eval of a Claude API application that will be hillclimbed, meaning improved over repeated paid rounds.

**Before the first full pass.** Make the first resolution check. An eval that is too coarse is cheapest to change at this point.

**Once the baseline run exists.** Compute the noise floor on the target metric: take the 95% confidence interval of the paired difference at the current n × R (cases times reps) and halve its width. Use the rep count that the baseline actually ran. If the plan said 4 reps and the run did 2, then R is 2.

**Before round 1.** Check resolution a second time. Discovering a gap after several paid rounds is the expensive way to learn of it. When the floor is too large for the decision, state that plainly with the numbers and offer remedies in order of cost: more reps, more cases, a pairwise or continuous metric, and lastly trimming.

**During the rounds.** If trimming was chosen, iterate on the discriminating cases only, those that tell the variants apart.

**After the last round.** A trimmed eval owes one more run, a confirmation on the full case set.

**Before reporting.** Rebuild the headline from the per-case `grade` values. An aggregate field can conceal a mean confused with a sum, or a per-rep figure confused with a per-case one, and such a mixup reads as a breakthrough that never happened.